**Claude's first pass shows my target company's margins expanding and its cloud growth speeding up. Can I go straight to writing the memo?**

Consider asking Claude for follow-up analysis first. During financial analysis in Claude, it helps to let the initial findings suggest additional perspectives.

For the accelerating cloud segment, ask Claude to analyze whether competitors are experiencing similar trends. For the expanding margins, request a comparison to peer margins, which tells you whether the change is company-specific or industry-wide. If you retrieved competitors' revenue growth and operating margins earlier through the S&P Global integration, Claude has peer figures to compare against before you move on to creating the memo.